**The Claude Tag admin settings page**

`claude.ai/admin-settings/claude-tag` is where access and organization-wide behavior for Claude Tag are set. Settings are organized by scope, meaning a channel, a workspace, or the whole organization. Each scope has its own page on the **Channels** tab under **Claude's access**, and the **Slack** page there covers the entire organization. Most of the controls require the Owner role or, on the Enterprise plan, the **Claude Tag Admin** permission.